**One busy helper keeps the whole session running**

A 3D-printing shop's quoting tool has a coordinator agent and helpers for materials, print time and shipping. To decide whether any of them is still busy, the developer listens to every helper separately and combines the results into a homemade "anyone working" flag.

Claude Managed Agents (beta) already does that combining. Each agent runs in a thread whose `status` is `running`, `idle`, `rescheduling` or `terminated`, and session status aggregates thread statuses: if any thread is `running`, then `session.status` is `running`. A shipping helper still comparing carriers keeps the session at `running` even when the coordinator and the other helpers sit idle.

The inference runs one way. A dynamic workflow run (a job the agent starts for work with many pieces) that is running also keeps the session `running` while none of its threads is working, so that status doesn't prove a thread is active.